**Attaching a resource to a Managed Agents session in Python**

Giving a Managed Agents session a resource means a POST to `/v1/sessions/{session_id}/resources`, answered with a `BetaManagedAgentsFileResource`. Sessions and deployments in the Anthropic Python SDK's beta namespace are made with `create`, but for session resources the method is called `add`: `client.beta.sessions.resources.add`. To check what a session holds, request a `SyncPageCursor[BetaManagedAgentsSessionResource]` from `client.beta.sessions.resources.list`. Both calls take the session ID as their first argument.

```python
# client: Anthropic Python SDK client; *_params: request parameters
attached = client.beta.sessions.resources.add(session_id, **add_params)  # add, not create
page = client.beta.sessions.resources.list(session_id, **list_params)
```